Five tools make up the interface through which Claude works with Databricks Genie over MCP. Two of them, `genie_ask` and `view_ask`, submit questions. A third, `genie_poll_response`, gets responses, and `genie_get_query_result` fetches full query datasets. The set is completed by `genie_cancel_response`. Together these are the tools listed for the Databricks Genie connector on the Claude marketplace.